**Two levels of impact: how NDWA compares individual help and community power**

The National Domestic Workers Alliance (NDWA) works for the respect, recognition, and rights of nannies, house cleaners, and home care workers. Its AI support tool, Ask Aya, is built on Claude. Anthropic's customer case study on NDWA reports that the organization regards the tool as a door into something larger than any single workplace negotiation. Ai-jen Poo, NDWA's co-founder and president, explained that view by separating two levels.

*The individual level.* A domestic worker is usually the only worker in the workplace, with no HR department and no coworkers to consult. Workers bring Ask Aya concrete requests, such as drafting a raise request or asking for time off. In a beta with 35 English and Spanish-speaking domestic workers, 25% negotiated an increase in pay. "There is a level of empowerment that can be achieved individually and supported by technology," Poo said.

*The community level.* Poo followed that statement with a contrast: "But there is a different level of impact that can be achieved in community." NDWA has built a community of roughly 400,000 workers, within a workforce that the Economic Policy Institute estimates at 2.2 million people.

*What joins the two.* NDWA's leaders call their approach "dignity-driven AI." Poo described its promise as "technology built with workers, governed by workers, and connected to the trusted support systems that help some of the most vulnerable workers in our economy build dignity, security, and voice." In her description, the technology is tied to the workers who shape it and to the support systems around them.